A radio network's playlist-reporting service rewrites its tool definitions at runtime. A helper function reads which code execution version the request declares and copies that string into every tool, out of fear that a mismatch breaks Claude's scripts.

The helper is unnecessary. In programmatic tool calling on the Claude API, the `allowed_callers` field lists who may call a tool, and it accepts both `"code_execution_20260120"` and `"code_execution_20260521"` interchangeably. A request declaring either tool version satisfies a tool that lists either caller. On a supported model such as `claude-sonnet-5-6`, this pairing works:

```python
tools = [
    {"type": "code_execution_20260521", "name": "code_execution"},
    {
        "name": "get_airplay",
        "description": "Return airplay rows as JSON objects.",
        "input_schema": {"type": "object", "properties": {"station": {"type": "string"}}},
        "allowed_callers": ["code_execution_20260120"],
    },
]
```

Responses tag the caller as `code_execution_20260120` whichever version was declared.